**What schema should my strict parser expect from the file list?**

*My requests send only `anthropic-beta: managed-agents-2026-04-01`. The parser rejects unknown keys, so I need the exact set.*

With that header and without `files-api-2025-04-14`, the Claude Files API's `GET /v1/files` response contains `data` and `next_page`, as in the stable shape, plus three older pagination fields kept for compatibility: `has_more`, `first_id` and `last_id`. In other respects these requests get the stable shapes, so file objects always include `expires_at`, which is `null` when the file has no expiration.

Mark the three older fields as optional in your schema. Later Managed Agents beta versions receive the plain shape, `{ data, next_page }`, and a parser that requires `has_more` would fail there.